Automatic import copies a Claude Desktop user's earlier work into an Enterprise Admin Console organization. On version 5.11492.0 or later, it migrates projects with their descriptions, folders, and sidebar pins, and live artifacts (interactive pages) with their earlier versions. It also migrates sessions that users imported from a Claude Desktop export or a folder, plus the projects and scheduled tasks of an export imported with **Import as my own**. Designs and slide decks require Claude Desktop 7.37095.0 or later.